Sorting by version suffix makes the 5-series Opus, Sonnet and Haiku choices for an autonomous agent easy to recall. The `-5-5` suffix covers all three families: `claude-opus-5-5`, `claude-sonnet-5-5` and `claude-haiku-5-5`. The `-5-6` suffix covers two, `claude-opus-5-6` and `claude-sonnet-5-6`, and plain `-5` likewise covers `claude-opus-5` and `claude-sonnet-5`. These seven IDs are all supported by Claude Managed Agents, a beta feature.